`HookEvent` is the literal type listing the hook events, the points at which hook callbacks are called, that the Python Agent SDK (`claude-agent-sdk`) supports. It has ten values, shown below. The TypeScript Agent SDK supports additional events that are absent from this list and that the Python SDK does not support.

```python
HookEvent = Literal[
    "PreToolUse",
    "PostToolUse",
    "PostToolUseFailure",
    "UserPromptSubmit",
    "Stop",
    "SubagentStop",
    "PreCompact",
    "Notification",
    "SubagentStart",
    "PermissionRequest",
]
```